**What should I expect to see when I decode the Google token my workload uses to federate to the Claude API?**

For Workload Identity Federation (WIF), a Google-signed identity token requested with the email included decodes to a payload like this:

```json
{
  "iss": "https://accounts.google.com",
  "aud": "https://api.anthropic.com",
  "sub": "104892...",
  "azp": "104892...",
  "email": "inference-worker@my-project.iam.gserviceaccount.com",
  "email_verified": true,
  "exp": 1775527120
}
```

That's seven claims: `iss`, `aud`, `sub`, `azp`, `email`, `email_verified`, and `exp`. The `iss` value is Google's issuer, and `aud` is the audience you asked for, which should be the one registered with Anthropic. Your service account appears as a numeric unique ID in `sub` and as a readable address in `email`. When fetching from the metadata server, `format=full` is what brings in `email`.